**Q: Spring.new put Claude on Vertex AI purely for speed, right? I didn't think security came into it.**

Security did come into it. Anthropic's customer story lists enterprise security and compliance as one of three reasons Spring.new, a natural-language app-building platform, selected Claude on Google Cloud's Vertex AI, alongside performance and reliable code generation. Running Claude on Vertex AI provided the enterprise-grade security that Spring.new's customers required. CEO Amitay Gilboa tied the choice to customer trust: "Google Cloud helps us gain trust with enterprise customers. It's about building trust and allowing them to know they're doing something new but in a safer environment."